Knowing what a metric means is different from knowing how to carry out an analysis. Anthropic's data team assigns the first, declarative knowledge, to an analytics agent's sources of truth. The second, procedural knowledge, covers the order in which to consult sources, the handling of ambiguous data and the shape of a finished analysis. According to "How Anthropic enables self-service data analytics with Claude" (June 3, 2026), that procedural knowledge lives in a skill, which Claude Code defines as a folder of markdown read by the agent on demand.